A game developer called Idris is thinking of attaching a slow job, about two minutes long, to an event in his Claude Code plugin so that it happens automatically. He asks whether the length matters.

It does. Among the common pitfalls in the advanced reference of the hook-development skill, which belongs to the plugin-dev plugin in anthropics/claude-plugins-official, is the long-running hook. A hook is a script or prompt that runs on a Claude Code event, and the reference's bad example is one that takes 2 minutes:

```bash
# BAD: Hook takes 2 minutes to run
sleep 120
# This will timeout and block the workflow
```

Two consequences are stated: the hook will time out, and it will block the workflow. The same reference lists setting appropriate timeouts for each hook type and tracking hook execution time among its best practices, both of which apply to Idris's plan.